**Q: I heard Claude has a built-in text editor tool in the API. So I just switch it on and Claude starts editing my files, right?**

Only half of it is built in. The text editor tool lets Claude work with files and directories much as a person would in a standard text editor: looking at them, changing text, creating new files. What Claude already has is the schema, the description of the operations that it can ask for and how to ask for them.

The implementation is still your job. Your application has to contain the code that actually opens, changes or creates the file when Claude makes a request. Without that code, Claude can ask for file operations but nothing carries them out.